**freee plugin: tools outside the `freee_api_` group**

The freee plugin for Claude lists seven tools in addition to its six `freee_api_` tools, which brings the total to 13:

```
freee_auth_status
freee_clear_auth
freee_current_user
freee_server_info
freee_list_companies
freee_get_current_company
freee_set_current_company
```

Every name begins with `freee_`. The Claude marketplace page for the plugin, which connects freee's products to Claude, gives these tools by name only and attaches no description to any of them.